**Q: Since making my widget I basically never open the Claude app on my Android phone. Now it says "Update in Claude" and shows old stuff. Why?**

The app needs a weekly visit. Open the Claude app while you're online at least once a week. If you don't, a custom widget can stop getting new content from connected apps, Claude, or a scheduled task, and it says "Update in Claude."

A stale widget doesn't mean its scheduled task has stopped. The task, a recurring job Claude sets up for content like a morning digest, keeps running until you delete it. Custom home screen widgets in Claude for Android are in beta on the Pro, Max, and Ultra plans.